An administrator at an engineering firm on Claude Enterprise has been asked to supply a key so that a teammate's dashboard can display details of one plugin. He has several kinds of key to choose from and does not know which the lookup will take.

The dashboard calls Get Plugin, `GET /v1/organizations/plugins/{plugin_id}`, in the Claude Plugins API. It accepts these credentials:

- an Admin API key with the `read:plugins` scope
- an Admin API key with the `read:org_audit` scope
- a Compliance Access Key with the `read:compliance_org_data` scope

The third option has a condition: `read:compliance_org_data` is accepted only while the Compliance API is enabled. He hands over an Admin API key scoped to `read:plugins`, which does not carry that condition. The Plugins API serves Claude Enterprise organizations only, excluding those with HIPAA readiness enabled.